**Q: How do I get access to Cotality's MCP server in Claude?**

Contact Cotality. The Claude marketplace listing for Cotality's MCP server says: "Contact support or Sales team for access." The listing does show an "Add to Claude" button, but its stated route to access is reaching out to Cotality's support team or its sales team. Cotality's MCP server is the integration that brings the company's property and location intelligence into Claude, including property data and analytics for real estate, mortgage, insurance, lending and appraisal workflows, so anyone planning to use those tools should start that conversation with Cotality.